Redeploying release 0.16.x or earlier of self-hosted Claude Managed Agents carries a risk for existing sessions. A redeploy is the rollback method that runs the old release on the migrated database. Sessions that the new release served can fail or end after such a rollback, and they can lose their `/workspace` files.